Hebbia, a financial services AI platform powered by Claude, is available to buy through the Claude Marketplace. An organization that already has an Anthropic commitment can apply that commitment to the purchase of Hebbia. The marketplace listing shows a "Request to buy" option and invites organizations to contact the team to find the right path for them.